A developer packages an editor extension into a single bundled file and wants it smaller. The extension only sends prompts, defines a few custom tools, renames sessions and reads settings, and the project already has zod and the MCP SDK installed.

The Claude Agent SDK for TypeScript has an entry point for this case. Version 0.3.282 added `@anthropic-ai/claude-agent-sdk/core`, a smaller entry point for apps that bundle the SDK. It covers query, the MCP tool helpers, session mutations and `resolveSettings`:

```ts
import { query, resolveSettings } from '@anthropic-ai/claude-agent-sdk/core';
```

The `core` entry point uses the app's installed zod and MCP SDK, so both packages need to stay in his project's dependencies. Before switching, he should check that everything the extension imports falls within those four areas.